The Batch API on the Claude API is an asynchronous queue for non-interactive workloads, and it accepts only independent, single-shot requests. A synchronous agent loop does not fit that form, because each turn depends on the tool result returned by the previous turn. To batch such an agent, the task itself has to be reshaped so that one request holds everything needed. The Claude Cookbook's cost-optimization guide (August 9, 2026) did this by pre-fetching a claims agent's records into a single request per claim.